**Refresh token replacement in Linked billing**

In Linked billing, part of the Claude Platform OAuth beta, each linked customer can have an OAuth access token that bills only that customer, renewed with a refresh token at `auth.claude.com`. Every refresh replaces the refresh token that you sent. When the replaced token arrives again for the first time within 30 seconds, the server returns a new pair of tokens and revokes the pair you never received. One exception applies: a token that was under 30 seconds old when it was replaced gets `invalid_grant` instead.